**Decision Guide: Matching a Need to a Tanium Cloud Capability**

Tanium Cloud is an endpoint security and management product offered in the Claude Marketplace. The questions below pair common needs with what its listing says the product does.

**Does one operator need to act on a very large number of devices?** The relevant component is Tanium Atlas, the AI-powered intelligence layer from Tanium. The listing claims that Atlas lets a single operator control millions of devices in seconds by writing natural-language prompts. Its stated scope covers endpoint management, exposure management and security operations. In the listing's words, it "gives one person the data, guidance, and reach that once took an entire team."

**Does an AI system outside Tanium need endpoint data?** Open APIs and MCP (Model Context Protocol) are the route. Through them, according to the listing, Tanium Cloud can supply real-time endpoint data to any AI agent, any workflow or any security frontier model. Atlas and these interfaces answer different questions: Atlas is how a person directs Tanium with prompts, and the APIs and MCP are how data reaches other agents, workflows and models.

**Is Microsoft Intune already in use?** Tanium Cloud supports Intune co-management, which serves unified, real-time device management across the organization's estate of devices.

**Does the organization already have an Anthropic commitment?** If so, that commitment can be applied to Tanium Cloud, which is bought through the Claude Marketplace. Buyers are asked to contact the team to find the right path for their organization.